**Worked example: three Claude Code background sessions, three recoveries**

A developer returns to agent view, the list of background sessions in Claude Code, and finds three of them in trouble.

The first row shows nothing after she opens it. About ten seconds pass without output even though the background service accepted the open, so Claude Code decides that the process relaying the terminal can't deliver output and gives up. The footer says the session isn't responding. Nothing has been stopped yet. She presses `Enter` on the row once more, Claude Code stops the stuck process and restarts the session, and the conversation resumes. Running `claude stop <id>` followed by `claude attach <id>` would have done the job from a shell.

The second session had been running a self-paced `/loop`. Its process ended while the loop was waiting, and the wakeup came due before the next process started:

```text
This session restarted 12m after its next /loop wakeup was due, so that wakeup will not fire. The loop stays stopped until Claude schedules it again: reply to continue it.
```

The missed wakeup won't fire late, so she replies `keep the loop running`. Claude reads the notice with her reply and can schedule the next wakeup.

The third was started with `--agent code-reviewer`, and the agent file has since been deleted. It resumes with a warning that the agent is no longer available, now using the default tools and system prompt without the agent's tool restrictions. She re-creates `.claude/agents/code-reviewer.md` in the session's project and resumes again. A personal agent would go in `~/.claude/agents/<name>.md`, and resuming with `--agent <name>` for an existing agent is the alternative.